**Why the bill no longer says Standard or Premium**

An admin on Claude Enterprise may notice that billing line items now read Claude Enterprise where Standard or Premium used to appear, and that seat types are labeled the same new way. If the org provisions users through SCIM directory sync with its identity provider, the labels on its group mappings might require an update as well. All three effects come from the Claude Enterprise seat migration.